Every Monday, a venture investor opens the partners' meeting with a look at who raised money in the sectors the firm follows. The partners want a single slide, and assembling it by hand takes up his Sunday evening.

The `funding-digest` skill in the S&P Global plugin for Claude is described as producing that format. It generates a polished one-page PowerPoint slide that summarizes key takeaways from two kinds of activity: recent funding rounds and notable capital markets activity. Its scope is the user's watched sectors or companies, so the slide can follow either a set of industries or a list of named businesses. To use it, he adds the plugin from the Claude Marketplace and asks Claude about recent deals in the areas he tracks. The listing's example digest is sourced from S&P Capital IQ.